A startup's technical co-founder, an Owner of the company's claude.ai organization, wants Claude Code sessions running on an office Mac and would prefer being walked through it.

The guided setup for a Claude Code self-hosted environment (public beta on Team and Enterprise plans) is a single command, run while signed in as an Owner:

```bash
claude self-hosted-runner setup
```

It opens an interactive Claude Code session that leads him through creating the environment in the admin UI. It then starts a local runner, the process that executes sessions, confirms that the runner registers, and writes a cheat sheet to `./runner-setup/CHEAT-SHEET.md`.

The version matters. On anything older than 2.1.224, the command starts an ordinary Claude session that treats the words as a prompt, and no guided setup appears.